`compaction` is a top-level Messages API parameter that compacts a conversation on demand. It is in beta on the Claude API and needs the `compact-2026-09-04` beta header. When a request includes the parameter, the API returns a signed `compaction` block that summarizes the messages in that request. Later requests send the block first, in place of the messages that it summarizes.